A developer advocate wants to write a new Zoom skill with an AI assistant's help and wonders whether that is allowed and in what order to work.

The CONTRIBUTING.md of the Zoom plugin in anthropics/knowledge-work-plugins says contributors can use Claude or other AI assistants to create or improve skills. It recommends three phases, each with prompts. Research comes first:

```
Research the official Zoom documentation for [topic].
Check the developer forum for common issues.
Find working code examples.
```

Drafting follows:

```
Create a skill following the SKILL.md template.
Include practical code examples.
Document known limitations and gotchas.
```

Validation is last:

```
Cross-check all information with official Zoom docs.
Verify code examples are syntactically correct.
Ensure links are valid.
```

He fills in `[topic]` with his subject and works through the phases in that order. SKILL.md, mentioned in the drafting prompt, is the entrypoint file of each skill directory in the plugin.